A junior developer on a birdwatching app asks in team chat whether last week's test conversations with the species-identification agent vanished when she stopped using them. They did not. In Claude Managed Agents (beta, on the Claude API and Claude Platform on AWS), sessions are stateful resources, and their transcripts persist until the developer deletes them. Clearing out the old tests is a step she has to take herself. The feature's data-handling status is in line with this: Managed Agents is not eligible for zero data retention (ZDR). There is exactly one exception, which is self-hosted Managed Agents under Legacy ZDR. Outside that case, ZDR eligibility does not apply. The endpoints covered by this status are `/v1/agents`, `/v1/sessions` and `/v1/environments`.